An architect has a LinkedIn draft about a finished renovation and wants a photo on it. One suitable picture was uploaded to Taplio earlier, and a newer one is still on his laptop. He expects to leave the conversation with Claude, open another site and attach the file there.

With the Taplio plugin for Claude, that step is unnecessary, because Taplio says media stays in the chat. Claude opens a panel showing the media library he has already built, or a drop zone for a new file. The earlier picture comes from the library panel, while the newer one goes into the drop zone. In both cases the media lands straight on the draft.

A walkthrough clip would be covered as well, since Taplio says Claude attaches the user's images or video.